Ruth is a medical writer assembling the background for a report on a rare enzyme deficiency. She seldom needs an entire article. What she needs is the paragraph or two that actually addresses her question, and she has been downloading papers, hunting for those passages and pasting them into Claude by hand.

Scholar Gateway by Wiley, a connector available with Claude for Life Sciences, matches how she works. Connectors link Claude directly to outside platforms and databases so that a user can query them in natural language. This one provides authenticated access to the most relevant snippets of scientific research papers, for use within Claude.

With it connected, Ruth asks her question about the enzyme deficiency and Claude draws on the pertinent excerpts. The response includes source citations, which she can carry over into her report.